**Does Anthropic scrape content behind logins or CAPTCHAs for Claude?**

*Does Anthropic's data collection for Claude get past password walls or CAPTCHA checks?*

It does not. Anthropic operates under strict policies and guidelines when gathering training data for Claude, and two examples it gives are that it does not access password-protected pages and does not bypass CAPTCHA controls. Web content is only one input: Anthropic also obtains datasets from third-party businesses under commercial agreements, and it carries out due diligence on the data that it licenses. These measures are among the steps Anthropic takes to reduce the privacy impact of model training on individuals.